The multi-language sample is a Zoom Team Chat or chatbot sample shape listed in the partner-built Zoom plugin's Team Chat sample comparison, in Anthropic's knowledge-work-plugins repository. According to that comparison, it is best when a developer needs parity across runtimes, and it is useful for comparing auth and verification patterns. The stated watch-out is that feature coverage often drifts between languages.